A global endpoint on Amazon Bedrock (`bedrock-runtime`) sends each Claude request dynamically to a region that has available capacity. This gives maximum availability and uptime, and no pricing premium is attached. Of Bedrock's two endpoint types, global and regional, the global one is recommended. It suits applications best when their data residency is flexible, and it is selected with the `global.` prefix on the model ID.